**Decision guide: when to run the legal-clinic cold-start interview, and what happens next**

The cold-start-interview skill sets up the legal-clinic plugin from Anthropic's claude-for-legal repository for a supervising professor. It is meant for four occasions: a fresh install, a clinic CLAUDE.md that still has placeholders, a deliberate redo of setup with `--redo`, and a re-check of integrations with `--check-integrations`.

The skill tells Claude to read `~/.claude/plugins/config/claude-for-legal/legal-clinic/CLAUDE.md` and choose its path from what it finds there.

| State of the file | What Claude is told to do |
|---|---|
| It does not exist | Start the interview. |
| It contains `<!-- SETUP PAUSED AT: -->` | Greet the user and offer to resume from that section. |
| It has `[PLACEHOLDER]` markers but no pause comment | Treat the template as never completed, and offer to start fresh or resume where the placeholders begin. |
| It is populated, with no placeholders and no pause comment | Treat the clinic as configured and skip, unless `--redo` was given. |

A finished file can also exist in the cache only. When a populated CLAUDE.md with no `[PLACEHOLDER]` markers is found at `~/.claude/plugins/cache/claude-for-legal/legal-clinic/*/CLAUDE.md` and not at the config path, Claude is to copy it to the config path and show the user what was migrated.

A professor who has only added or removed an MCP connector does not need to redo setup. The `--check-integrations` argument repeats just the integration-availability check (Clio, document storage) and updates the `## Available integrations` section. The role, ethical preconditions, supervision style and practice-area templates are left as they were.